Claude Opus 5.6 and Claude Sonnet 5.6 are subject to the preserved-thinking prefix check on every account, as Claude Fable 5.2 and Claude Mythos 5.2 are. In the prefix check, the Claude API verifies that the conversation before a replayed `thinking` block is unchanged. For Claude Opus 5.6 and Claude Sonnet 5.6, this rule is stated but has not yet been observed directly.